Hume AI and Anthropic were described by Hume founder Alan Cowen as "mission-driven, research-based companies with strong scientific cultures and a long-term focus on AI alignment." Anthropic's Hume AI case study, which carries the quotation, says the two companies aim to ensure that as voice AI becomes ubiquitous, it optimizes for human wellbeing and builds genuine trust with users.